A store change for the Files API on a self-hosted Claude Managed Agents server doesn't free the operator to discard the earlier store. The store is the bucket, or for servers on one host the directory, that holds each file's contents, and files stay in the first store that held them. Keep the earlier bucket or directory after the change. A database backup doesn't include file contents, so it can't stand in for the earlier store. The Files API is in preview on self-hosted servers.